Deep into a long conversation with Claude, a hard turn may receive less reasoning than it would have near the start. The remedy is prompt guidance on that turn, such as closing the user message with the sentence `Please think hard before responding.`, which leaves the cached prompt as it is. This decline is expected behavior of adaptive thinking, Claude's per-request choice of whether and how much to think: the amount tends to drop with conversation length.